**`install.ps1` and `install.cmd`: native Claude Code installers for Windows**

Claude Code has two native install commands for Windows, one per shell. In PowerShell, whose prompt shows `PS C:\`, the installer is `install.ps1`:

```powershell
irm https://claude.ai/install.ps1 | iex
```

In CMD, whose prompt shows `C:\` without the `PS`, the installer is `install.cmd`:

```batch
curl -fsSL https://claude.ai/install.cmd -o install.cmd && install.cmd && del install.cmd
```

The two commands are not interchangeable, so each must be run in the shell it was written for.